Mapping a buying committee, sizing a total addressable market (TAM), or preparing for a meeting can each be completed by Claude as a finished go-to-market job. So can account research, account and lead scoring, and analysis of a competitor or tech stack. Each job is handled by chaining ZoomInfo tools together, and those chains are supplied as the pre-built skills of the ZoomInfo plugin.